**An idle notice that arrives in reduced form**

After asking Claude to report when another local Claude Code session goes idle, you may see the notice in your transcript although Claude never receives it, or the notice may lack the one-line status from the finished turn. The first symptom comes from the asking session's settings and the second from the watched session's. In each case the notice does get through, only with something removed. The cause is the inbound control `hold`, which applies to idle notices, a feature needing Claude Code v2.1.236 or later on both ends.